A quality-assurance lead proposes a simple safeguard for her team's note extraction: someone will look over the output afterward and catch anything odd. A colleague asks whether that covers every kind of error.

According to `failure-modes.md` in Anthropic's clinical-note-extract skill (anthropics/healthcare repository), three failures are silent, with no signal in the output that anything went wrong. They are batched-document recall collapse (findings missed in later notes when notes share one prompt), silent output truncation (a subset presented as a complete list), and unit/value confusion on numerics (swapped or implausible numbers).

For these, the file says, the guard has to be structural, not a post-hoc check. It names one for each: one note per call against recall collapse, an explicit completeness count against truncation, and a range flag against numeric confusion.